**We've outgrown our rate limits. I ask Google for more, like any other cloud quota, correct?** *Years of Google Cloud experience here, but Claude Models on Google Cloud (Anthropic managed) is new to me.*

You can ask for more, but the habit points you to the wrong team. On this offering, which is the Claude API run by Anthropic and reached through your Google Cloud project, rate limits count as part of Claude itself. That puts them with Anthropic Support: https://support.claude.com/en/articles/9015913-how-to-get-support.

Higher limits can be requested, and Anthropic's rate limits documentation for Claude Models on Google Cloud (Anthropic managed) is the place to look for how to make the request. Google Cloud Support remains your contact for the Google Cloud account, access, and billing.